# Message Batches API and zero data retention

The Message Batches API, which processes groups of Claude Messages requests asynchronously, is not eligible for zero data retention (ZDR). The reason lies in how the feature operates: asynchronous processing requires storage. Data from the Message Batches API is retained for 29 days.